When a listener in the email-agent demo of Anthropic's claude-agent-sdk-demos repository needs typed fields from Claude, it describes the answer twice: once as a TypeScript interface and once as a JSON Schema object with `properties` and `required`. Listeners are event-driven TypeScript scripts, and the `smart_classifier` example selects `model: "haiku"` because it wants fast classification. A shortened version:

```typescript
interface ClassificationResult {
  reasoning: string;
}

const result = await context.callAgent<ClassificationResult>({
  prompt: `Classify this email: ${email.subject}`,
  schema: {
    type: "object",
    properties: { reasoning: { type: "string" } },
    required: ["reasoning"]
  },
  model: "haiku"
});
```

The method that accepts the prompt and schema is `callAgent` on the `ListenerContext`.